Five items disqualify a Compose file from running an uninterrupted change to an MCP tunnel in Claude Enterprise: `name`, `networks`, `ports`, `container_name` and any named volume. So does any service outside the trio of `setup`, `mcp-proxy` and `tunnel-client`. If `docker-compose.yaml` contains one of these, skip the no-gap method, which runs a second Compose project beside the first on one host. Use the ordinary deployment instead, during which the host accepts no new requests until open calls end and the new tunnel client connects.